The `api_key` entry of the `server` section, `server.api_key` (variable `CMA_SERVER__API_KEY`), is the server API key of a self-hosted Claude Managed Agents server, and it has no default. The store backend, meaning the place where the server keeps its data, determines whether you must provide it. Under `store.backend: postgres` it is required, with one exception: `auth.refuse_server_api_key` set to `true`. Under `store.backend: memory` you can omit it, and the server then generates a key, saves it in a file, and logs the path to that file.